After five customer interviews, Jonas, a product researcher, usually prints his notes, highlights repeated ideas, and hunts for a sentence that supports each one. He wants the themes and the supporting lines without the highlighter.

This is a multi-step task for the unified Claude experience, in which chat and Claude Cowork share one conversation. Jonas attaches his notes and asks:

```
Go through these five interview notes and pull out the top themes, with a quote for each.
```

Claude reads all five and replies with a list of themes, each backed by a quote from the notes. Jonas doesn't have to split the job into steps, because Claude works through them on its own.

The unified experience is available on Pro, Max, and Ultra plans on web, desktop, and mobile, and on Team and Enterprise plans where **Chat and Cowork unified** is turned on.